Oren administers developer accounts at an architecture firm. His script edits a Claude API key and gets back HTTP 400. He assumes the JSON is malformed and spends twenty minutes checking quotation marks.

A 400 from this call can come with a more specific code. Update API Key, the beta Claude API endpoint `POST /v1/organizations/api_keys/{api_key_id}`, lists two error codes under HTTP status 400: `org_api_key_limit_exceeded` and `workspace_api_key_limit_exceeded`. The code is the value of `error.details.error_code` in the response body. Oren should print that field before touching his JSON. If it holds either of those two values, he knows which endpoint-specific error he has hit. The call can also return the Claude API's general HTTP errors, so his handler should allow for other failures as well.